**We're watching our input token budget pretty closely. If I attach a handful of sample inputs to each tool, roughly how much heavier do my requests get?**

It depends on the shape of each sample. Entries in `input_examples`, the optional array of example input objects on a Claude API tool definition, are included in the prompt, so each one adds input tokens. Plan on about 100 tokens for an example holding a few flat values and about 200 for one with nested objects.

By those figures, three flat examples such as `{"location": "Tokyo, Japan", "unit": "celsius"}` add around 300 input tokens, and three nested ones add around 600. The numbers are approximate and apply per example. To spend them selectively, favor tools with nested objects, optional parameters or format-sensitive inputs, where examples are particularly useful.